A dance studio's booking app uses Claude to write class descriptions. Each time an instructor grumbles, the developer tweaks a sentence in the prompt, and nobody can say whether this week's descriptions beat last week's.

Steps were skipped here. Anthropic's prompt engineering guide for Claude expects three things to be in place before any tuning begins:

1. Success criteria for the use case, clearly defined.
2. Some ways of testing empirically against those criteria.
3. A first draft prompt to improve.

The studio has only the third. Anthropic advises spending time on the missing groundwork first. The developer agrees with the instructors on what a good description contains, such as level, style and what to wear, and gathers sample classes to check outputs against. Prompt engineering starts after that, with each edit judged by the tests. Anthropic's page "Define success criteria and build evaluations" helps with the first two items.